Skill and plugin scanning on Claude Enterprise plans does not replace a user's own judgment about what to install. It covers one kind of risk, third-party skills and plugins built to misuse their access, and its pass result is not a full safety guarantee. Because of those limits, users should choose what they add carefully and install skills and plugins only from sources they trust.